SOC 2 is among the compliance credentials that Anthropic maintains, and Anthropic holds it in two forms: Type I and Type II. The credential is stated for commercial products such as Claude for Work and the Anthropic API. In Anthropic's list it is written as "SOC 2 Type I & Type II", alongside ISO 27001:2022, ISO/IEC 42001:2023 and a HIPAA-ready configuration with a BAA available.